# Design note: the senior roles in MCP governance

In the Model Context Protocol (MCP) project, Core Maintainers provide project-wide technical leadership, and Lead Maintainer is the founding role. Both act in defined situations and leave routine decisions to others.

**Triggers.** Core Maintainers get involved when something is escalated to them, when a question cuts across areas, and when a process names them. Specification changes and the approval of Maintainers are two such processes. Lead Maintainers have a narrower trigger: a contested governance decision, or a matter on which Core Maintainers cannot decide.

**Challenges to decision-makers.** Someone who disagrees with a working group lead (WG Lead), an interest group facilitator (IG Facilitator) or a Maintainer's decision goes to a Core Maintainer, then to a Lead Maintainer, with 7 business days as the response time. When Core Maintainers disagree among themselves, a Lead Maintainer takes the matter with a response time of 10 business days, and no second escalation exists.

**Neutrality.** Some working group and interest group disputes reach Core Maintainers directly. The Core Maintainer designated to resolve a group dispute must have no organizational affiliation in common with the parties.

**Severe incidents.** Under the EU Cyber Resilience Act (CRA) escalation rule, a Maintainer who learns of an actively exploited vulnerability or a severe incident must immediately alert a Core Maintainer or Lead Maintainer in `#security-disclosures` on Discord while fixing it. The person alerted works with the Linux Foundation CRA steward.

**Availability.** Core Maintainers should signal early when they have less time. After 6 months with no part in governance or technical decisions, a Core Maintainer is reviewed by Lead Maintainers, who may move them to emeritus status, which carries no duties or privileges.